A developer at a travel booking company builds an assistant that chats with customers for a long time. Halfway through a conversation, she sometimes needs to alter what one of the assistant's tools looks like. She wants to know whether she can do that and still keep what has already been cached.

Anthropic announced a feature for this case on September 22, 2026, as a beta on the Claude API. A mid-conversation system message, meaning a system message placed partway through a conversation, can now carry a tool's full definition. The definition can therefore change while the conversation is under way, and the prompt cache is kept. To use it, she sends the `inline-tools-2026-09-15` header and puts the definition in a `tool_addition` block inside that system message.